**Who works with Skillfully? Just corporate employers, or schools and nonprofits too?**

Anthropic's case study on Skillfully, which offers Claude-powered job simulations for hiring, names partners of two kinds. On the employer side, Skillfully partners with companies such as Ernst & Young and Athena to transform their hiring practices. A second group, CUNY, America Needs You and American Student Assistance, helps it open doors for historically underrepresented talent. The case study notes that job-seekers like first-generation college students benefit in particular. CEO Brett Waikart called CUNY and America Needs You "community college and workforce development partners" who are preparing some of the most talented, skilled, aspiring workers in the country.